Noor, an IT manager at an architecture practice, asks what happens if the proxy for her Claude Code runners goes down: do sessions refuse to start, or carry on without it?

Claude Code's self-hosted Agent Proxy (public beta) has a check for this. She stops the proxy and starts a session at claude.ai/code in her self-hosted environment. The check passes when the session doesn't start and the runner's log or the session's error contains `the self-hosted agent proxy at`. Then she starts the proxy again.

Timing matters, because an outage can interrupt running sessions. Noor runs this check last, after the runner token checks, and only while no other runner uses the proxy. She skips it on any runner that sets `SELF_HOSTED_RUNNER_SKIP_AGENT_PROXY_CHECK=1`.